Ten minutes is all that a reviewer at a translation agency has for a pull request claiming that the log collector "handles admin sign-offs already." The collector calls `GET /v1/compliance/activities` with no `activity_types[]` filter, so it does receive Security posture activities from the Compliance API Activity Feed. The review comes down to two questions.

**What happens to unrecognized values?** The handler should pass through any `type` or field value that it does not know, such as `org_security_control_attestation_updated` if that type is new to it.

**What happens to late activities?** An activity can become queryable with a `created_at` already in the past, and a collector that asks only for newer activities misses it. The reviewer looks for a 4-hour re-read on every run, a 15-day re-read once a day, and deduplication on `id`.